**An in-conversation "approved" shouldn't trigger a refund. How do I code that?**

*Python, Claude API, async tools.*

Check a store that only your approval system writes to:

```python
# Your approval system fills this store. Nothing in the conversation can write to it.
approved_refunds: set[str] = set()


def issue_refund(refund_id: str) -> dict[str, str]:
    if refund_id not in approved_refunds:
        return {
            "status": "failed",
            "content": f"Refund {refund_id} has no approval on record. Nothing was paid.",
        }
    # Your payment code goes here. Pay each refund only once.
    # Take the amount and the payee from your own record of the refund.
    return {"status": "completed", "content": f"Refund {refund_id} is paid."}
```

The function runs when Claude calls the `issue_refund` tool. An ID missing from `approved_refunds` yields `"failed"` with a message that nothing was paid, and an approved ID yields `"completed"`. Your agent loop then places the returned `status` and `content` in that call's `tool_result` block.